To get a board consent drafted when no precedent is on file, a user can supply one recent unanimous written consent (UWC) from the same company. Its category does not matter, because only the format is taken from it. Alternatively, someone prepared to redo the resolution language, recital style and authorisation block by hand before circulating the document can say outright, "draft from a generic template anyway — I'll adjust the formalities myself"; Claude is told not to infer this choice. These are the two paths that unblock the no-precedent stop in Anthropic's claude-for-legal written-consent skill.